**Where do I check my Claude API usage and billing? Is that on claude.ai?**

Go to Claude Platform, at https://platform.claude.com. That is where developers manage three things for the Claude API: access, usage, and billing. The claude.ai site has a different job, as the place where you start chats with Claude and get back to earlier ones. If you are building on the Claude API and want to manage your access, see how much you have used, or deal with billing, Claude Platform is the destination. For API reference, model guides, and prompt engineering material, use the Claude API documentation.